**Q: I'm new to writing protocols and working from the NIH/FDA template that comes with the clinical-trial-protocol skill in anthropics/healthcare. What makes one objective the "primary" one, and why should I care so much about it?**

The NIH/FDA clinical protocol template in that skill treats the primary objective as the trial's main question. It matters because this objective generally drives the trial's statistical planning. The template's own example is the calculation of the sample size, which has to provide appropriate power for statistical testing. The template describes any objective as the purpose for performing the study, stated as a scientific question and phrased as a statement of purpose such as to assess, to determine, to compare or to evaluate.